**Q: There's a block with `"type": "container_upload"` in my response content. What is it, and what's in it?**

That block represents a file uploaded to the container. In a Claude Messages API response, `container_upload` is one of the content block types that can appear in the `content` array, and it is small: besides `type`, its only field is the file's `file_id`, a string.

```json
{"type": "container_upload", "file_id": "..."}
```

Details about the container itself are elsewhere. The response's top-level `container` field, which is non-null when a container tool such as code execution was used, gives the container's `id` and `expires_at`. Use the `container_upload` block for the uploaded file's ID and the `container` field for the container's.